Claude Mythos 5.2 is the model that Anthropic called "our most advanced cybersecurity model." The description is Anthropic's own and appeared in the company's November 30, 2026 announcement that Claude Mythos 5.2 was available in AWS GovCloud (US), where eligible, verified U.S. public sector security teams could work with it through Amazon Bedrock.